**Q: I'm just getting started with the Claude Compliance API, and the Claude Code managed-settings events are full of IDs beginning with `cmsp_` and `rbac_group_`. What do these point to?**

They are tagged IDs, and the prefix tells you the kind of object. An ID starting with `cmsp_` identifies a Claude Code managed-settings profile, and an ID starting with `rbac_group_` identifies a user group.

In records from `GET /v1/compliance/activities`, profile IDs appear in `profile_id`, for example on `org_claude_code_managed_settings_profile_created` and `org_claude_code_managed_settings_profile_deleted`, and in `catch_all_profile_id` on `org_claude_code_managed_settings_assignments_updated`. Group IDs appear in `group_id`. You will see the two kinds together on `org_claude_code_managed_settings_assignment_deactivated` and in each entry of the `ranked` array on `org_claude_code_managed_settings_assignments_updated`, where a group is paired with a profile.